# Worked example: a first bootstrap response for Claude Desktop

An administrator is building a bootstrap server, the HTTPS endpoint that hands each Claude Desktop user a JSON configuration. For Alice on the trading team, the server returns `200 OK`, `Content-Type: application/json`, and this body:

```json
{
  "inferenceProvider": "gateway",
  "inferenceGatewayBaseUrl": "https://llm-gateway.example.corp",
  "inferenceCredentialKind": "interactive",
  "inferenceModels": ["claude-opus-5", "claude-sonnet-5"],
  "managedMcpServers": [{ "name": "internal-tools", "url": "https://mcp.example.corp/sse", "transport": "sse" }],
  "allowedEgressHosts": ["*.example.corp", "pypi.org"],
  "otlpResourceAttributes": { "user.email": "alice@example.corp", "team": "trading" },
  "expiresAt": 1778700000
}
```

**Format.** The managed-configuration key names sit at the top level, which makes this the flat format described by `bootstrap-config-v1.schema.json`. The recommended alternative is `bootstrap-config-v2.schema.json`, a nested format with a discriminated `inference` object. Claude Desktop accepts both. The two JSON Schemas are published under `/third-party/claude-desktop/schemas/`, are generated from the same source as the configuration reference, and are updated with every release.

**Key names.** The response may hold any subset of the schema's keys, spelled exactly as the managed-configuration names are. A misspelled key is one the app doesn't recognize, so it is ignored. A correctly named key with an invalid value is riskier, since it can turn a restriction on. If Alice's device ran a version earlier than Claude Desktop 19.28495.0, the server would have to use the earlier name for any key that has one.

**Catching mistakes early.** To get autocomplete and validation while editing, the administrator references the schema from the response template. A JSON template does this with a `"$schema"` entry, and a YAML template with a `# yaml-language-server: $schema=…` comment.